**If I merge a Bundle's two repo lists into one set, is that its complete GitHub reach?**

*I've done access inventories for years, and a union of the grants is normally all it takes.*

Here the union falls short. A Claude Tag Bundle's write access list (`repositories`) and read-only list (`read_only_repositories`) aren't a full audit, because a Bundle can hold access that both lists leave out, for example to a personal account's repositories. Wildcards add a second gap: an entry such as `acme-labs/*` covers every repository that Claude's GitHub App reaches in that GitHub organization, including ones it reaches later, so the entry doesn't name them. Use the lists as one input to the inventory. They come from the Claude Tag API, which is in beta and limited to Claude Enterprise organizations.